Kwame is piloting Claude Desktop on 3P (third-party mode) with forty insurance adjusters. He wants the words "Pilot program" always visible so that people remember to send feedback, and his sticky notes on monitors keep falling off.

The `banner` key ("Organization banner", since version 1.7196.0) fits. It is an object in the managed configuration that shows a persistent banner across the top of the app window after sign-in.

His first attempt contained only `text`, and nothing appeared. The boolean `enabled` is what turns the banner on; when it is false or unset, the other banner fields are ignored. The working version includes both:

```json
{
  "banner": {
    "enabled": true,
    "text": "Pilot program: tell us what works"
  }
}
```

When the pilot ends, setting `enabled` to `false` removes the banner even if the text stays in the configuration.